**Q: I'm forking claude-desktop-buddy. I have a feeling the frog GIFs aren't under the same MIT license as the rest of the repo. Is that right?**

Yes, that is correct. The GIFs in the bufo character pack, found in `characters/bufo` of Anthropic's claude-desktop-buddy repository, come from the community bufo emoji set at [bufo.zone](https://bufo.zone), and the repository's MIT license does not cover them. The bufo README states this directly and points readers to the top-level `LICENSE` file on the matter. Someone forking the ESP32 desk pet project should therefore not assume that the MIT terms extend to the frog artwork, and the `LICENSE` file at the root of the repository is the place to check.